A startup engineer's request to generate a PowerPoint deck with Skills keeps failing, and she wants an orderly way to find the cause.

The Skills Cookbook guide, `skills/CLAUDE.md` in anthropics/claude-cookbooks, lists five checks for debugging API errors:

1. Confirm that `anthropic.__version__` is `2.0.0` or later.
2. Verify that beta headers are passed per request.
3. Ensure the code_execution tool is included; the guide marks `code_execution_20250825` as required.
4. Inspect the response structure with `print(response)`.
5. Look for error details in `response.stop_reason`.

The version can be checked from a terminal:

```bash
python -c "import anthropic; print(f'SDK Version: {anthropic.__version__}')"
```

Per-request headers matter because, according to the guide, putting the Skills beta in `default_headers` requires code_execution on all requests. They belong in the `betas` parameter of `client.beta.messages.create()`.